**From requirement to code: four requests from a product team (Anthropic Python SDK)**

A product team building on the Claude API sent its Python developer four requirements. Each one maps to a specific feature of the `anthropic` package.

*"No secrets in the repository."* The developer constructs `anthropic.Anthropic()` without arguments. Credentials then come from `ANTHROPIC_API_KEY`, from `ANTHROPIC_AUTH_TOKEN`, or from an `ant auth login` profile. The explicit `api_key="your-api-key"` argument stays unused, as it is meant only for injecting a specific key when that is unavoidable.

*"The startup greeting should give up waiting quickly but try several times."* A per-call override gives this one request to `claude-opus-5-6` a 5-second timeout and as many as 5 retries:

```python
client.with_options(timeout=5.0, max_retries=5).messages.create(
    model="claude-opus-5-6",
    max_tokens=1024,
    messages=[{"role": "user", "content": "Hello"}],
)
```

*"The new web handler is async."* That handler gets `anthropic.AsyncAnthropic()`. Left at its defaults, this client runs on the httpx2 backend, and it can be opened with `async with`.

*"The handler must cope with high concurrency."* For that kind of async workload the SDK offers an aiohttp backend. The developer installs `anthropic[aiohttp]` and swaps the HTTP client:

```python
from anthropic import AsyncAnthropic, DefaultAioHttpClient

async with AsyncAnthropic(http_client=DefaultAioHttpClient()) as client:
    ...
```

Passing `DefaultAioHttpClient()` as `http_client` is what replaces httpx2 with aiohttp for this client.